**400 "this endpoint is not supported for this organization type" when listing Claude Academy enrollments. Which parameter did I get wrong?**

None of them. This particular 400 from `GET /v1/organizations/academy/enrollments` concerns the organization behind your API key. The Admin API returns the message `this endpoint is not supported for this organization type` when the key belongs to an organization that isn't a Claude Enterprise organization.

Adjusting `limit`, `order_by` or the filters won't clear it. Replace the key with one from a Claude Enterprise organization. For the request to succeed, that key should be an active Enterprise Admin API key with the `read:academy` scope, since the wrong kind of key produces a 401 and a missing scope produces a 403.